Each `configs` entry of `agent_toolset_20260401`, the built-in toolset in Claude Managed Agents (beta), adjusts one tool. Its `name` identifies that tool and takes a built-in tool name such as `edit` or `web_search`. The entry can also carry `enabled`, a `permission_policy`, and an optional `type` that has the same value as `name`. Whatever the entry sets overrides `default_config`, the baseline for every tool in the set, for that tool.

```json
{
  "type": "agent_toolset_20260401",
  "configs": [
    { "name": "edit", "type": "edit", "enabled": false }
  ]
}
```